Whether the local user's video capture has started, stopped or failed is one question, and what resolution a video now has is another; the Zoom Video SDK for Web answers them with separate events. A change in local capture state arrives as `video-capturing-change`. A change in resolution arrives as `video-dimension-change`. Both appear under Video in the reference table of the partner-built Zoom plugin in Anthropic's knowledge-work-plugins repository.

```javascript
client.on('video-capturing-change', (payload) => {
  const { state } = payload;
  // state: 'Started' | 'Stopped' | 'Failed'
});
```